Zoom Calendar's `acl` group covers five endpoints for a calendar's ACL rules. In the Zoom plugin's granular scopes reference (anthropics/knowledge-work-plugins), each is listed with an unsuffixed OAuth scope and the same scope ending in `:admin`; no `:master` form appears.

```
Create a new ACL rule                  calendar:write:acl
Delete an existing ACL rule            calendar:delete:acl
Update the specified ACL rule          calendar:update:acl
Get the specified ACL rule             calendar:read:acl
List ACL rules of specified calendar   calendar:read:list_acl
```